`v1/`, `v2/` and later folders in a hillclimb working directory each hold one round of improving a Claude-powered app against a fixed eval. `change.md` gives the analyzer's account of what changed and why, while `change.patch` is the actual diff applied to the codebase. The round's results, summary and transcripts are stored alongside them.

```
v1/
  change.md
  change.patch
  results.jsonl  summary.json  traces/<id>_rep<k>.json
```